**Four practices for a Zoom bot that uses an outside API and a database**

API rate limiting handling, error handling for external APIs, database connection pooling and user data privacy make up a four-item list of best practices for one Zoom Team Chat chatbot sample. Two items concern calls to a third-party service, one concerns database connections and one concerns user data. The list comes from the Zoom plugin's Team Chat samples reference, in Anthropic's knowledge-work-plugins repository, which attaches it to Zoom's image search bot, unsplash-chatbot.